**Sending a client tool's output back to Claude**

Say Claude requested `get_stock_price` with `{"ticker": "^GSPC"}`, your code ran it, and the answer was "259.75 USD". To hand that answer to the model in the Claude API, send it in a subsequent message with the `user` role, linked to the original call by copying that call's `id` into `tool_use_id`:

```json
[
  {
    "type": "tool_result",
    "tool_use_id": "toolu_01D7FLrfh4GYq7yT1ULFeyMV",
    "content": "259.75 USD"
  }
]
```

The block that does this job is called `tool_result`, and it pairs with the earlier `tool_use` block.